**Our key management already lives in Google Cloud. What's the overall process for getting Claude to use one of our keys, and can I get help with it?**

The feature you want is customer-managed encryption keys (CMEK) with Google Cloud KMS, Google's key management service. The work has three stages. You create a Cloud KMS key, you give Anthropic access to it, and you put it to use in your Claude product. That product can be Claude Platform, Claude Enterprise, or Claude Models on Google Cloud (Anthropic managed).

If you would rather be guided than follow each step by hand, Claude Code can set the feature up for you. Give it this prompt:

```text
/claude-api help me configure a customer-managed encryption key with Google Cloud KMS
```